GitHub can count an approving review from a bot toward a required number of approvals, so that number alone does not guarantee that a human signed off. Teams with Claude in the PR review loop close the gap by assigning a human code owner to every path and making code owner review mandatory. They also disable bypass, have new commits dismiss earlier approvals, and never let agents hold a code owner's credentials. With branch protection configured this way, approval comes from a person informed by Claude's findings, which preserves separation of duties.